The "Start (host)" flow of the iOS Join/Start Pattern, part of the Meeting SDK skill in the Zoom plugin for Claude (anthropics/knowledge-work-plugins), covers an iOS app that starts a meeting as its host. It begins on the backend, which provides two things: the host's `ZAK` and a role-aware signature. With those in hand, the app calls the start path and passes the host token.